When a developer's OAuth app is linked to a Claude account through Sign in with Claude (beta) and the sign-in asks only for sign-in scopes, the link is the user's, and no organization owns it. Signing in repeatedly never leaves that user with several such links to the same app, because the maximum is one. The lasting link with this ownership and this limit is the sign-in connection.